**Comparison: three ways to fall back after a Claude refusal, seen from the bill**

Fallback on Claude Platform means getting an answer from another model after the first model declines. A developer can rely on server-side fallback, rely on client-side fallback, or write the retry by hand. The pricing is shared among the three, while the developer's duties differ.

*What stays the same.* No approach carries a fallback fee. A refusal that is billed costs what the refusing model charges for that request, and the retry is a separate charge at the fallback model's prices, added on top.

*The cache problem that all three face.* A prompt cache belongs to a single model. The fallback model cannot use what the first model cached, so the retry writes the conversation into the fallback model's own cache. Fallback credit is the remedy: the portion that had already been cached is billed at the cache read price instead.

*Who redeems the credit.*

| Approach | Fallback credit |
| --- | --- |
| Server-side fallback | Applied for you |
| Client-side fallback | Applied for you |
| Retry written by hand | Redeemed by sending the token from the refusal |

*Reporting.* Server-side fallback returns one response that reports each attempt made for the request. Cost accounting should price those attempts individually, because each one belongs to the model that ran it.

The practical difference falls on the hand-written retry. Its code has to keep the token that arrived with the refusal and include it in the retry in order to get the read price on the previously cached part of the conversation.